**Keeping a proxy token out of `gateway.yaml`**

When a proxy in front of your model provider expects a secret header, the Claude apps gateway can read the secret at boot instead of holding it in its config file. Store it in a file or an environment variable, then reference it from the upstream's `headers:` map (Claude Code v2.1.277 or later on all replicas).

```yaml
    headers:
      x-proxy-token: ${file:/secrets/proxy-token}
```

An environment variable has to hold a value, since an empty one stops the gateway from starting. The mechanism is called secret expansion, written `${file:/path}` for files and `${VAR}` for variables.